The earlier copy, in a Resumable Messages turn on the Claude API (beta, header `resumption-2026-10-08`), is text from the refusing model that the other model started again after the `fallback` block, the marker of the handoff. This happens to refused text with no tool result after it. The application handles that copy in two separate places. It takes the copy off the display that the user reads. It leaves the copy in `messages`, the conversation sent with later requests.